While moving a finance agent to Claude, Kenji keeps polishing the docstring and type hints of a policy lookup function. With the OpenAI Agents SDK that was the right habit, since `@function_tool` derives the tool schema from type hints and the docstring. He wonders where that wording belongs now.

The Claude Agent SDK for Python asks for it in the decorator. `@tool` takes the name, the description and the schema as explicit arguments, so what Kenji writes there is what the model sees. He moves the docstring text into the second argument and turns the type hints into the third:

```python
from claude_agent_sdk import tool

@tool(
    "check_policy",
    "Look up the expense policy for a category. Returns the approval limit. Valid categories: meals, travel, software, other.",
    {"category": str, "amount": float},
)
async def check_policy_claude(args):
    ...
```

The list of valid categories reaches the model through that description argument.